**Worked example: building a Figma plugin by describing the problem**

This example follows Austin Lau, an Anthropic growth marketer, as reported in an Anthropic article from January 2026.

**The builder.** Austin had never written code before Claude Code, and when the product launched he had to Google how to open a terminal and saw no obvious use for it as a marketer. His way in was a Slack guide from an Anthropic colleague on installing Claude Code as a non-technical employee.

**The target.** His advice is to look for work that is repetitive or could be automated. Making ad variations qualified, because it meant endless copying, pasting and switching between Figma and Google Docs.

**The prompt.** Austin holds that coding knowledge is unnecessary and that a clear, concise explanation of the challenge is what counts. He opened Claude Code and wrote:

```
Claude, I'm working in Figma. I really want to be able to solve this challenge of this repetitive copy and pasting. Can you help me build a Figma plugin to help me solve my challenge?
```

**The build.** Claude did the research, evaluating how best to build a plugin and what limitations applied, and then started prototyping. After some troubleshooting, a working plugin was installed in Figma. The project took about 45 minutes to an hour.

**The result.** Austin specifies the frame of the creative and pastes in, just once, all the headline copy variations from a Google Sheet. One click then generates dozens of ad variants. In his words, the plugin "will create all the different permutations for that single image."

**The return.** Anthropic reported a saving of nearly 30 minutes each time Austin updates a large batch of creatives across multiple aspect ratios.